File attachments in Claude for M365, for users signed in with a Claude account, are uploaded to Anthropic with the user's Claude sign-in at the moment they are attached, before the message is sent. This upload does not happen when code execution is off for the organization. Each uploaded file expires 28 days after the add-in uploads it. If Anthropic does not accept an expiry for the user's organization, the file is uploaded with no expiry. The add-in does not delete files itself.